From 15 people to 700 in two years, with over 60% of Fortune 500 companies served: these are the growth figures Anthropic gives on its Problem Solvers page for one of the companies building on Claude. Anthropic adds that it worked with the company for most of that period. The company is Cursor, the AI-native coding platform led by co-founder and CEO Michael Truell.